**Q: New to `ant`. Do I have to hand-write JSON to post a user message to a Managed Agents session?**

No. In the Anthropic CLI, the beta command `ant beta:sessions:events send` accepts its request body as YAML on stdin, and a heredoc is a convenient way to supply it. With the Claude Managed Agents session ID in `$SID`:

```sh
ant beta:sessions:events send --session-id "$SID" > /dev/null <<'YAML'
events:
  - type: user.message
    content:
      - type: text
        text: Summarize the repo README
YAML
```

The top-level key is `events`, which holds a list. This list has one item with `type: user.message`, and that item carries a `content` list. The content entry has `type: text` and puts the message itself in `text`. The `> /dev/null` redirect discards the command's own output.